On a property-management tool, a landlord attaches last year's rent schedule to a running Claude agent by mistake and clicks "remove". The developer writes that handler by copying the attach code, session ID first, and it no longer matches the method's signature.

In Claude Managed Agents, a file attached to a session is a session resource, and the Anthropic Go SDK detaches it with `client.Beta.Sessions.Resources.Delete`. This call arranges its IDs differently from `Add` and `List` on the same namespace. Those two take the session ID as the positional argument. `Delete` takes the resource ID there, and the session ID moves into the params struct as `SessionID`:

```go
if _, err := client.Beta.Sessions.Resources.Delete(ctx, resource.ID, anthropic.BetaSessionResourceDeleteParams{
    SessionID: session.ID,
}); err != nil {
    panic(err)
}
```

Here `resource.ID` is the `sesrsc_...` value that `Add` returned when the schedule was attached.